**Embedding a WorkOS UI widget. Which skill in the Claude plugin applies, and for which widgets?**

The skill is `workos-widgets`, part of the WorkOS plugin in the Claude marketplace. It is meant for use when you are implementing, embedding or debugging a WorkOS Widget. Its description specifies four widgets: User Management, User Profile, Admin Portal SSO Connection, and Admin Portal Domain Verification. Embedding the User Profile widget falls within that scope, and so does debugging the Admin Portal SSO Connection widget. The plugin's other skill, `workos`, is the one described for new AuthKit setups and for requests about WorkOS docs URLs, terms or dashboard fields.